# Pairing session: adding slides and video to a training library's search

Two engineers maintain a training library whose search results feed a Claude assistant. Their Python script uses the `voyageai` package from Voyage AI by MongoDB:

```python
import voyageai

vo = voyageai.Client()
texts = ["How to reset the badge printer", "Forklift safety overview"]
result = vo.embed(texts, model="voyage-4", input_type="document")
```

The newer engineer asked what the call returns. Her colleague said that it returns text embeddings, numerical representations that make semantic similarity measurable. He added that the same technique serves recommendations and anomaly detection as well as search.

She then proposed keeping `vo.embed` and changing only the model name in order to index slide screenshots. He pointed out that Voyage AI's multimodal models are called with `multimodal_embed()` instead of `embed()`. Contextualized chunk models likewise use `contextualized_embed()`, and rerankers use `rerank()`. Voyage AI also makes general-purpose and domain-specific embedding models.

Her first candidate was `voyage-multimodal-3`. It handles interleaved text and content-rich images, including screenshots of PDFs, slides, tables, and figures, so it suits the slide decks. It has a 32,000-token context length and always returns 1024 dimensions. It is also the previous generation of `voyage-multimodal-3.5`.

The library holds recorded demonstrations too, and that settled the choice. `voyage-multimodal-3.5` vectorizes interleaved text, images, and videos, and it is described as the first production-grade video embedding model. Its context length is also 32,000 tokens, but its dimension is selectable: 1024 by default, or 256, 512, or 2048.